**What clicking the blue indicator does**

A blue indicator at the bottom of the Claude chat window appears after a user clicks the "+" button and selects "Research," and it doubles as an off switch. Someone who no longer wants Claude to run multi-search investigations can click it, and that click disables Research. This applies to users on paid Claude plans (Pro, Max, Team, or Enterprise) working on the web, in Claude Desktop, or in Claude Mobile.